**Q: I'm building a dashboard for multiagent runs in Claude Managed Agents and want each webhook notification to land on the right thread's row. I thought the payloads gave no way to match them up. Did I miss something?**

You may be remembering the older payloads. On June 9, 2026, the `session.thread_*` webhook events gained a field named `session_thread_id`. It identifies the multiagent thread that triggered the event. Key your dashboard rows on that value, and when a `session.thread_*` event arrives, read `session_thread_id` to find the row to update.